**Lab: read a pod's SPIFFE ID, then write its federation rule**

*Goal:* write `subject_prefix` for a Kubernetes workload whose Idira Secure Workload Access (SWA) ID contains a pod or container name, so that Workload Identity Federation accepts its JWT-SVID (a short-lived identity token) for the Claude API.

**Step 1.** Use `kubectl exec` in the application container. A debug container may not work: if the node group's policy doesn't match it, SWA won't issue a JWT-SVID there.

**Step 2a.** If spiffe-helper writes the token to a file, print its issuer, subject, audience and lifetime:

```bash
jq -rR 'split(".")[1] | gsub("-";"+") | gsub("_";"/") | @base64d | fromjson
 | {iss, sub, aud, lifetime: (.exp - .iat)}' "$ANTHROPIC_IDENTITY_TOKEN_FILE"
```

**Step 2b.** If the application fetches tokens from the SWA Agent itself, set `SPIFFE_ENDPOINT_SOCKET` to `unix:///tmp/swa-agent/public/api.sock` and run this Python with py-spiffe:

```python
import base64, json
from spiffe import JwtSource

with JwtSource() as source:
    svid = source.fetch_svid(audience={"https://api.anthropic.com"})
payload = svid.token.split(".")[1]
claims = json.loads(base64.urlsafe_b64decode(payload + "=" * (-len(payload) % 4)))
print("sub:", claims["sub"])
```

**Step 3.** Locate the pod or container name in `sub`.

- *Name at the end:* swap it for `*` and keep the slash, as in `spiffe://prod.example.com/k8s-nodegroup/ns/my-namespace/sa/my-service-account/*`.
- *Name earlier in the ID:* put the `*` at that position, and add a `condition` to the rule that checks the remaining part of the ID.

**Step 4.** List the other workloads whose SPIFFE IDs begin with your prefix. A `subject_prefix` that ends in `*` matches all of them.